# Where the token savings of programmatic tool calling come from

In direct tool calling on the Claude API, each tool result returns to the model and occupies its context. Programmatic tool calling, which depends on the code execution tool at version `code_execution_20260120` or later, moves the calls into a script that Claude writes and runs in a container. Three mechanisms lower token consumption.

First, the results of programmatic calls stay out of Claude's context, and the final output of the code is all that enters it. Second, intermediate work such as filtering, aggregation and other transformations runs as code and uses no model tokens. Third, many calls share one code execution, which carries less overhead than a separate model turn for each. As a rough illustration, invoking 10 tools directly takes about 10 times the tokens of invoking them from code and returning a summary.

Anthropic's internal evaluations, run on a production Claude model, show how the effect depends on the workload:

* A project-management agent benchmark with 75 tools saw billed input tokens fall by roughly 38 percent, while task accuracy did not change.
* On τ²-bench, covering the airline, retail and telecom domains, scores stayed the same and cost rose by roughly 8 percent. Each turn there makes one or two sequential tool calls.
* In production API traffic, requests with 10 to 49 definitions in the `tools` array typically save 20 to 40 percent of tokens when the feature is enabled.

The τ²-bench result marks the boundary: sequential single-call workflows do not benefit. The other figures are also not guarantees, because actual savings vary with the shape of the workload.